**Worked example: one pull request under the review-pr instructions**

This example follows an imagined pull request through the instructions in `.claude/commands/review-pr.md`, a command file in the anthropics/claude-code-action repository on GitHub. Suppose the pull request adds a function and updates the documentation for it.

*Step 1: divide the review.* Claude is told to use subagents, meaning reviewers that each take one key area. The five are security-code-reviewer, documentation-accuracy-reviewer, test-coverage-reviewer, performance-reviewer and code-quality-reviewer.

*Step 2: set the first filter.* The command says: "Instruct each to only provide noteworthy feedback." Every subagent therefore starts with the direction to report only what deserves attention. Imagine that test-coverage-reviewer reports an untested branch in the new function, documentation-accuracy-reviewer reports a wrong parameter name in the docs, and code-quality-reviewer remarks on a variable name.

*Step 3: apply the second filter.* After the subagents finish, Claude is to review what they returned and "post only the feedback that you also deem noteworthy." If Claude judges the first two reports noteworthy and the naming remark minor, the naming remark is not posted, even though a subagent raised it.

*Step 4: choose where each comment goes.* The untested branch and the wrong parameter name are specific issues, so the command calls for inline comments, which are attached to particular lines of the change. A remark that the change is well organized counts as a general observation or praise, so it belongs in a top-level comment on the pull request as a whole.

*Step 5: keep it short.* The command's final instruction applies to both kinds of comment: "Keep feedback concise."